Claude Academy's example prompt for an interactive PDF form asks Claude for a registration form for the 2025 Innovation Summit. It lists four sections: Attendee Information, Registration Details, Session Interests and Communication Preferences. Full name and email are marked required, while company/organization and job title are optional. Choices come with an input type: a dropdown of ticket types with prices, such as Full Conference Pass ($899) and Student Pass ($99), and checkboxes for dietary preferences. The prompt ends by requesting a professional color scheme, a branded header with event details, and contact info.